Disabling an account in the identity provider is a way to keep someone out of a Claude Enterprise organization that requires single sign-on. It stops new sign-ins, but the person remains in the organization's member list. The opposite approach has its own gap: when an admin removes the member and leaves the identity provider account active, automatic provisioning can add the person back the next time they sign in.